In Anthropic's claude-for-legal repository, the `ip-legal` plugin's `oss-review` skill tells Claude to establish the scope of an open source license review as one of three things. The first is a dependency list: package.json, requirements.txt, go.mod, Gemfile, Cargo.toml, pom.xml, or an SBOM (software bill of materials). The second is a single library. The third is outbound code that the team is preparing to open-source. If the user passed a path, Claude infers the scope from the file; otherwise it asks.